A user's API key must never show up in the conversation or in Claude's context while Claude helps set up Anthropic's computer-use-best-practices demo. To keep it out, Claude is limited to checking for the key's presence and is forbidden from displaying the `.env` file where the key is stored. That rules out `cat`, `Read`, and any `grep` that lacks the `-q` flag. The rule belongs to the environment check of the `first-run` skill, which guides new users of the demo in the claude-quickstarts repository.